Re-adding a removed member to a Claude Team or Enterprise organization follows the same steps as adding a new member. For an invitation, an Admin or above goes to Organization settings > Members, clicks "Add member," enters the email address, selects a seat type, sets the role and permissions, and clicks "Add members." When the email address is the same one the person used before, their account history is maintained.